**Q: I've built plenty of log collectors and want Claude for Government audit events oldest first, in big batches. What does the Compliance API let me control?**

Two parameters handle this. `limit` sets the maximum events per page, from 1 to 5000, and defaults to 100. `order` is `desc` for newest first, which is the default, or `asc` for oldest first.

```http
GET https://<claude-for-government-host>/gateway-api/v1/compliance/activities?order=asc&limit=5000
x-api-key: <your-compliance-api-key>
```

Send the same `order` value with every page, not only the first. The paging cursors depend on it: `after_id`, which takes the previous response's `last_id`, continues in that order, while `before_id`, which takes its `first_id`, goes back the other way.